**Q: We deploy from GitHub Actions. Is there anything special about writing a Claude API federation rule for it, compared with an issuer of our own?**

Yes. GitHub Actions is one of the well-known shared issuers, along with GitLab, Buildkite, Terraform Cloud and Google. A federation rule on any of these must constrain tenant identity in its `match` conditions, in one of three ways:

- an identity-bearing claim
- a tenant-pinning subject prefix, such as `repo:YOUR_ORG/...`
- a CEL condition that references one of those identity claims, for example `claims.repository_owner`

This `match` object for `POST /v1/organizations/federation_rules` takes the subject prefix route, pinning the rule to one organization's repository and branch:

```json
"match": {
  "subject_prefix": "repo:my-org/my-repo:ref:refs/heads/main"
}
```